**Minimal Python state for tracking an in-flight Claude summary?**

*What variable do I keep, and how do I create and clear it?*

Keep one optional future, `pending: Future[BetaMessage] | None`. For background compaction (beta `compact-2026-09-04`) on the Claude API with `claude-opus-5-6`, create it on a single-worker executor:

```python
executor = ThreadPoolExecutor(max_workers=1)

sent = len(history)
pending = executor.submit(
    client.beta.messages.create,
    model="claude-opus-5-6",
    max_tokens=16000,
    system=SYSTEM,
    betas=["compact-2026-09-04"],
    messages=history.copy(),
    compaction={"type": "summarize"},
)
```

`client` is `anthropic.Anthropic()` and `SYSTEM` is your system prompt. Once `pending.done()` returns true, take `pending.result()`, replace the first `sent` messages with it if its `stop_reason` is `"compaction"`, and set `pending = None`.